**Q: After watching "Claude Cowork in an Hour: Where do I start?", how would I decide what to delegate next? Surely some things are quicker to handle myself.**

Some are, and Anthropic's webinar accounts for that. It offers a quick framework for picking your next task, which addresses three points: what is worth handing off to Claude Cowork, what is faster to do yourself, and how to tell the difference before you start. Anthropic describes the result as a simple way to look at your own to-do list and know what goes to Claude Cowork next. The session also gives viewers one question to ask themselves before starting any task, with the aim that Claude Cowork becomes the default instead of the afterthought.